# Share or Publish to org: choosing how a Claude plugin reaches colleagues

A plugin you built or uploaded in claude.ai or the Claude desktop app can reach coworkers in two ways. Both are features of Team and Enterprise plans. On a personal plan, **Share** either doesn't appear or offers an upgrade to a Team plan.

**Pick Share when you can name the recipients.** Sharing reaches only the people you add, and nobody has to approve it.

**Pick Publish to org when the audience is potentially everyone.** Publishing places the plugin in your organization's library, and an Owner then decides who can find and install it. It can reach the whole organization, but whether you may publish depends on the **Publishing** setting an Owner has chosen:

| Publishing setting | What it means for you |
|---|---|
| **Requires review** | Your plugin waits until an Owner approves it. |
| **Open** | Your plugin is published with no review. If your organization scans what members publish, it goes live after the security scan passes. |
| **Off** | The organization accepts no plugins from members, and your plugin's page has no **Publish to org**. |

Team plans start at **Open** and stay there unless an Owner changes the setting.

For example, a member who wants two teammates to try a plugin should share it, since no approval is involved. A member who wants the plugin offered across the company should publish it. If **Publish to org** is absent from their plugin, the setting may be **Off**, which is an Owner's choice.